`input_transformations`, returned by the Claude Messages API under the beta header `thinking-binding-controls-2026-08-01`, is an array describing what happened to replayed thinking blocks. Its value is `[]` when nothing was dropped and nothing failed the preserved-thinking check, which verifies a block against the conversation that produced it. Otherwise the array holds one entry for each affected block. The entries come in two types: `thinking_dropped` for a removed block, and `thinking_mismatch_allowed` for a block that failed but still reached the model.